**User accounts in Claude Desktop on 3P**

Claude Desktop on third-party (3P) handles user accounts differently for each deployment type:

- **Your cloud provider or gateway**, configured from MDM, a local file, or a bootstrap server: users need no Claude account.
- **Enterprise Admin Console**: users sign in with a Claude account to receive their settings.
- **Claude API**: users can sign in with Claude Console.
- **Claude for Government**: users sign in with a Claude for Government account.